The OAuth setup guide in the zoom-mcp skill belongs to the partner-built Zoom plugin in Anthropic's knowledge-work-plugins repository on GitHub. It documents one path for connecting to the Zoom MCP server: a Zoom General app that uses user-level OAuth. Under this model, each user authorizes with their own Zoom account. The bearer token produced by that authorization is then passed by the connector bundled with the plugin, which is defined in the plugin's `.mcp.json` file.